**The `thinking` text field: summary or nothing**

The `thinking` field inside a thinking block of a Claude Messages API response has two possible contents: a summary of the reasoning, or no text. It never carries the raw thinking. Empty is the default, as in this block returned by `claude-opus-5-6`:

```json
{
  "type": "thinking",
  "thinking": "",
  "signature": "EosnCkYICxIMMb3LzNrMu..."
}
```

A request that sets `display` to `"summarized"` gets the field filled with a readable summary.